**I'm stuck on our OneLogin SSO configuration for Claude and want to contact Support. What should I send them?**

Include two things in your message to the Claude Support team: your OneLogin domain and a screenshot of your SAML configuration. If what you're missing is the Audience (Entity ID), the ACS URL, or the SCIM credentials, look in the WorkOS setup flow in your Claude organization's settings, since those values come from there and not from Support. The Claude Help Center article "Set up single sign-on" may also help, as it describes the end-to-end single sign-on (SSO) flow, including domain verification and choosing a provisioning approach.